A center of excellence, the specialized AI team described in Anthropic's Enterprise AI Transformation Guide for Retail, should include three kinds of members. Technical architects understand system integration and data flows. Domain experts from each major function translate business needs into AI opportunities. Data scientists optimize model performance and identify emerging capabilities. The guide lists these roles in Step 3, "Scale impact."